Camila, who administers tools for a nonprofit's volunteer developers, runs a script to change one volunteer's role in a Workspace and gets HTTP 400 back. Her script treats every 400 as a typo in the payload, so she rereads her JSON several times without finding one.

The script calls the Claude API's Update Workspace Member endpoint (beta), a POST to `/v1/organizations/workspaces/{workspace_id}/members/{user_id}`. One failure listed for this endpoint has HTTP status 400 and carries the code `workspace_member_limit_exceeded` in the response body at `error.details.error_code`. Camila should read that field before deciding what the 400 means. She adds a branch to her script that matches `workspace_member_limit_exceeded` and prints it by name. The endpoint can also return the general HTTP errors common to any method, so her script still handles other failures separately.